**Scoping evals for a Claude app with several flows**

Six flows in a Claude application call for six separate evals, not a single one that tries to cover them all. A builder asked to measure one of those flows should produce the eval for that flow alone and go no further. Folding every flow into one measurement is the failure mode known as building the grand unified eval, and the rule that guards against it is one eval per flow.